A beekeeping-supplies shop runs a Claude Managed Agents session that rewrites its seasonal catalogue. The developer can see the run in the Claude Console but would like it in the shell where she already works. The `ant` CLI does this with `ant beta:sessions connect`, which attaches a terminal to an existing session.

She needs version 1.32.0 or later of the CLI and the ID of a session in her own workspace. Three places supply that ID: the response returned when the session was created, the output of `ant beta:sessions list`, and the Console. She copies it and passes it as the argument:

```bash
ant beta:sessions connect sesn_011CZkZAtmR3yMPDzynEDxu7
```

Run like this, without the `--web` flag, the command needs an interactive terminal.